Cohere's `rerank-english-v3.0`, the reranking model in the Claude Cookbook guide "Enhancing RAG with contextual retrieval" (September 13, 2024), receives two pieces of text for each candidate chunk: the original chunk content and the contextual description generated for that chunk. Having both gives it rich information for precise relevance judgments. The Python code joins them into one string per candidate.

```python
documents = [
    f"{res['metadata']['original_content']}\n\nContext: {res['metadata']['contextualized_content']}"
    for res in semantic_results
]
```